On Amazon Bedrock, Claude's PDF support comes with one condition: base64 sources only. A base64 source is a PDF encoded and placed in the request itself. Within that limit the feature covers all models and both APIs, the Messages API and Managed Agents. The accepted `document` block, written in Python with `pdf_data` as the encoded file, looks like this:

```python
{
    "type": "document",
    "source": {
        "type": "base64",
        "media_type": "application/pdf",
        "data": pdf_data,
    },
}
```